**`client.Messages.Create` with `MessageCreateParams` on Bedrock (C#)**

`client.Messages.Create` sends one request to Claude on Amazon Bedrock when `client` is an `AnthropicBedrockClient` from Anthropic's C# SDK. Its argument, `MessageCreateParams`, sets `Model`, `MaxTokens` and `Messages`.

```csharp
using Anthropic.Bedrock;
using Anthropic.Models.Messages;

AnthropicBedrockClient client = new(
    await AnthropicBedrockCredentialsHelper.FromEnv()
    ?? throw new InvalidOperationException("AWS credentials not configured.")
);

var response = await client.Messages.Create(new MessageCreateParams
{
    Model = "global.anthropic.claude-opus-4-6-v1",
    MaxTokens = 256,
    Messages = [new() { Role = Role.User, Content = "Hello, world" }],
});
```

The model shown is Claude Opus 4.6. Models numbered 4.6 or lower don't support API version `2026-10-21` on Bedrock, which the latest SDK sends by default, so pin the SDK to a version from before that default.